**When a request in my Claude API message thread gets refused, does that exchange stay in the SDK helper's history and poison later turns?**

It doesn't stay. Your code receives the response with `stop_reason: "refusal"` in the normal way, but the SDK helper for message threads (beta) discards that turn and takes back the messages you passed to the refused call. The following turn doesn't continue the old server-side thread. The helper opens a new one with a create request built on the conversation as it stood before the refused turn. A fresh thread is needed because the API might already hold the refused turn, and a continue request has no way to remove it.

Streaming gets the same treatment: if you stop reading once the stream has shown `stop_reason: "refusal"`, the helper counts that turn as refused.